An edited proxy config that seems to have no effect in a Docker Compose MCP tunnel has simply not been loaded yet. `docker compose up -d` leaves the container in place when just the contents of a file change, and the proxy picks up only `tls.cert_file` on its own, never `config.yaml`. The mcp-tunnels plugin therefore states that config changes always require `docker compose restart mcp-proxy`, where mcp-proxy is the service running Anthropic's tunnel proxy.